Counting turns from trace data can produce a number that is too high. Consider a Claude Managed Agents session with async tools in which a turn runs, goes idle at `requires_action`, and later runs again. That single turn has two periods of `running`, and each period is covered separately. The unit that covers each one is the OpenTelemetry turn span, so this turn yields more than one of them. Managed Agents is in beta and takes the `managed-agents-2026-04-01` header.